# Schema complexity limits in Claude structured outputs

Structured outputs on the Claude API cover JSON outputs and strict tool use, in which a tool is marked `strict: true`. The API compiles the JSON schemas in a request, and compilation takes longer as schemas grow more complex. To guard against excessive compile times, the API restricts complexity at three levels.

The first level is explicit and can be counted in advance. A request may contain at most 256 tools with `strict: true`, and no other explicit limit exists. Some rules and limits differ on Claude 5.5 and earlier models, so this statement should not be carried over to them unchecked.

The second level consists of internal limits on the size of the compiled schemas. Optional parameters, union types, nested objects, and the number of tools interact, and their combination can inflate the compiled result out of proportion. A request that stays under 256 strict tools can therefore still be too large. In that case the API answers with a 400 error carrying this message:

```
Schema is too complex for compilation.
```

The message refers to the combined complexity of the request's schemas, which is more than can be compiled efficiently.

Time is the last level. The API enforces a compilation timeout of 180 seconds, which a schema might reach if it passes the explicit check but compiles to something very large. The remedy for the timeout and for the 400 error is identical: reduce the complexity of the schema.